A legal-research tool drafts its analysis on Claude Fable 5.1 and hands follow-up questions to Claude Opus 5.6. The developer wonders whether the follow-ups build on the earlier reasoning. They don't: Opus 5.6 can't read Fable 5.1's thinking blocks, the reasoning that your code sends back with the history. The API drops them for that request with no error.

Preserved thinking, the Claude feature that governs this, sets these limits among the models that have it:

- Blocks from Claude Fable 5.2 and Claude Mythos 5.2 can be read only by Fable 5.2, Mythos 5.2, and Opus 5.6.
- Blocks from Fable 5.1, Claude Mythos 5.1, Claude Fable 5, and Claude Mythos 5 can be read only by Fable 5.2, Mythos 5.2, Fable 5.1, and Mythos 5.1.

To keep Fable 5.1's reasoning, send follow-ups to one of those last four models.